**Prompt caching in the Claude API: the idea and its two phases**

Prompt caching is a Claude API feature that stores context from a prompt so that later requests can reuse it. Material that improves every response Claude generates, such as detailed instructions and example responses, becomes more practical to include when it can be stored once and reused.

In the Claude Cookbook prompt caching tutorial (published August 14, 2024, with Python code using `claude-sonnet-4-5`), caching is switched on by marking a content block. A content block is one element of a message's `content` list, and the marker is a `cache_control` key on the block to be cached:

```python
instructions = "Detailed instructions and example responses go here."

block = {
    "type": "text",
    "text": instructions,
    "cache_control": {"type": "ephemeral"},
}
```

The tutorial's baseline request carries no `cache_control` parameter and is a non-cached call.

A marked block passes through two phases. The first is cache creation. The earliest request that includes `cache_control` has nothing to read yet, so Claude processes every token, and the request takes about as long as a non-cached one. What distinguishes it is that the tokens are stored in the cache for future use.

The second phase is the cache hit. When an entry exists and another request arrives with the same content and the same `cache_control` parameter, that request reads from the cache and does not process all of the tokens again. The performance benefit of prompt caching appears at this point, which means that at least two calls are needed to observe it: one to write the entry and one to read it.